`inferenceIdpOidc`, the Claude Desktop on 3P key that defines the organization's OpenID Connect identity provider (since version 2.7032.0), is marked "Consent required". When a bootstrap server, a server that returns configuration values to the app, delivers this key, the value applies only after the user approves it. The exception is a bootstrap server whose address was set by machine-scoped device management. The `trustBootstrapDelivery` key overrides this default. No approval is needed when the value is set in an MDM (mobile device management) profile, in the local configuration file, or in the Enterprise Admin Console.